# Which fix does a `hooks module did not load:` line call for?

When Claude Code can't load a mod's hooks module, it writes a line that begins with the mod's name, continues with `hooks module did not load:`, and then gives a reason. Top-level code that threw is one cause. The general rule is to fix the error the reason names, and for a syntax error the reason supplies the file and line. Three kinds of reason concern deeply nested code, and they differ in where you have to look.

| Reason | What went wrong | Where to look |
| :- | :- | :- |
| `code nested too deep to scan: more than 2000 scopes` | Functions, blocks, loops or other scopes nest more than 2,000 deep | The named file |
| `the engine ran out of stack linking the file and its imports` | Code is nested too deeply, or the chain of imports is too long | The named file and the files its imports reach |
| `code nested too deep to scan (the parser stopped: <message>)` or `the engine ran out of stack loading the file (code nested too deep): <message>` | Claude Code ran out of stack reading one file | The named file |

For the scope limit, rewrite the code so its scopes nest less. You can check without a session, because `claude plugin validate` reports the same reason.

The linking error has two remedies: rewrite the most deeply nested code to nest less, or shorten the import chain.

With the last pair, the reason has no line number and doesn't say what kind of code is nested. Search the file yourself for its deepest part and reduce the nesting there.

If the linking error or either of the last pair comes from a mod someone else wrote, ask its author for the fix.